# Briefing: the layout and reading order of the zoom-apps-sdk skill

**Subject.** zoom-apps-sdk is a reference skill in the partner-built Zoom plugin for Claude, published in anthropics/knowledge-work-plugins. It supports building web apps that run inside the Zoom client.

**Layout.** Its documentation sits in four folders:

- `concepts/` covers architecture, running contexts and security.
- `examples/` holds complete working code for the quick start, In-Client OAuth, Layers immersive and camera modes, collaborate mode, guest mode, breakout rooms and app communication.
- `troubleshooting/` handles common issues, debugging and migration.
- `references/` documents APIs, events, the Layers API, OAuth and Zoom Mail.

**Reading order.** Newcomers get a seven-step path that moves across those folders:

1. Preflight checks come first, in `RUNBOOK.md`.
2. Architecture follows, in `concepts/architecture.md`.
3. The first app, an Express + SDK Hello World with ngrok for local development, is in `examples/quick-start.md`.
4. Running contexts, the places where an app runs (inMeeting, inMainClient, inWebinar and others), are in `concepts/running-contexts.md`.
5. In-Client OAuth with PKCE is in `examples/in-client-oauth.md`.
6. Features come from the 100+ SDK methods in `references/apis.md`.
7. Troubleshooting starts at `troubleshooting/common-issues.md`.

**Why step 5 teaches In-Client OAuth.** The skill rates this flow, started by `zoomSdk.authorize()`, as the best experience for users because no browser redirect occurs. It advises falling back to the web redirect flow only for the initial install from the Marketplace.